**How deep a failed run's error goes**

Anyone looking for further fields inside a paused deployment's error variant will find none documented in the Anthropic Terraform provider. The schema stops at the variant name, whether that name is `unknown_error`, `agent_archived_error` or any of the other twelve. This is true of all 14 variants that the `anthropic_beta_deployment` data source nests under `paused_reason.error.error`, the attribute for the failed run's error.

```text
paused_reason
  error
    error
      unknown_error
```